**Q: My understanding is that policy-monitor only proposes wording and leaves our actual privacy policy untouched. Correct?**

That's correct. In the privacy-legal plugin of Anthropic's claude-for-legal repository, the `policy-monitor` skill does not update the privacy policy itself. Its job is to find gaps between the policy and the team's practice, draft suggested language for them, and flag the decisions that someone has to make. A human reviews and approves every change. A sweep report, for example, quotes the current policy, describes the gap and offers drafted text under a "Suggested language" heading that names where in the policy it would go.